A data analyst building a survey-tagging script signs in on his laptop with `ant auth login` and picks a new workspace. The script keeps using an old key anyway. He eventually finds a line in his shell profile, added months ago, that exports it.

The explanation is credential precedence, the order in which Claude's tools choose among credentials. When the `ANTHROPIC_API_KEY` environment variable is set, both the Claude SDK and the `ant` CLI use it. They don't look for a CLI sign-in or for Workload Identity Federation, the short-lived-token method for CI, servers, and clusters. His browser sign-in was therefore never consulted.

A credential that code passes directly to the SDK comes before even `ANTHROPIC_API_KEY`. To have his sign-in used, he unsets the variable and checks that the script doesn't hand the SDK client a credential of its own.